**Q: Did AWS comment on Claude Mythos 5.2 coming to GovCloud?**

It did, through Alex Martinez, Director of Global Government Solutions Architecture at AWS, who was quoted in Anthropic's November 30, 2026 announcement. Martinez said: "Government security teams have told us they want frontier AI for cyber defense without giving up the controls their missions require. With Claude Mythos 5.2 in AWS GovCloud (US), verified defenders can find and fix vulnerabilities faster, on infrastructure built for ITAR workloads and operated by U.S. citizens." The verification comes through Anthropic's Cyber Verification Program, and the model is offered through Amazon Bedrock.